**We alert on 4xx responses from the Claude API. Will that catch a broken compaction rollout?**

Only partly. With on-demand compaction (beta, header `compact-2026-09-04`), your code swaps the summarized messages for the returned `compaction` block. Leaving summarized messages in front of the block does produce a 400, `compaction_block_misplaced`, so your alert sees that one.

Two other mistakes can pass with no error. If a later request omits the block, the call can succeed while Claude receives no summary. If summarized messages remain after the block, the API can accept them and send them to Claude a second time.

Check the outgoing payload in your own code instead: after a swap, each request should hold exactly one `compaction` block, in first position, and none of the messages that it summarizes.